**Who else in the tenant can pass your rule? A threat model for Azure federation with the Claude API**

To federate Azure workloads with the Claude API, you create one app registration in your Microsoft Entra tenant as the token audience. Any identity in the tenant may request a token for it. The federation rule, which decides which tokens are exchanged for an Anthropic access token, therefore has to do the narrowing.

Consider three callers and the check that stops each.

*A caller holding a token issued for another application.* The rule's `audience` field rejects it.

*A caller admitted through a later edit to the issuer record.* The issuer URL pins the tenant today, and `claims.tid` stays in place as a second layer against that kind of configuration drift.

*A different managed identity or service principal in the same tenant.* It can obtain a token with the right audience and the right tenant, so neither earlier check stops it. Only an `oid` match (or `azp`/`appid`, the caller's client ID) separates your workload from it. A rule that omits this match, or relies on a wildcard or partial-GUID `subject_prefix`, authorizes every managed identity and service principal in the tenant.

A v2.0 rule that covers all three looks like this, with the object ID written out in full in practice:

```json
"match": {
  "audience": "<APP_ID>",
  "claims": {
    "oid": "9f8e7d6c-1a2b-3c4d-5e6f-...",
    "tid": "<TENANT_ID>"
  }
}
```

Setting `subject_prefix` to that full object ID is equivalent, and the Claude Console wizard sets both. The field can accompany `claims` or replace it. A prefix behaves as an exact match here only because these Entra `sub` values are fixed-length, 36-character canonical GUIDs, a guarantee that comes from Entra rather than from `subject_prefix`.